After a reorganization, a finance analyst notices that Claude still routes invoice questions to someone who moved teams, and still mentions a spreadsheet the group retired.

Claude Tag keeps adding memory notes (the notes Claude uses in later threads) as it works, so they can go out of date as an organization changes. Upkeep happens in the channel, at any time, with three kinds of request.

To view what Claude has picked up:

`@Claude what do you remember about this channel?`

To correct something wrong:

`@Claude remember for this channel: [corrected version]`

To prune something stale:

`@Claude that's outdated, forget the entry about [topic]`

The analyst would start by viewing the notes, then give the corrected invoice owner with the second request, and remove the entry about the old spreadsheet with the third.